**A 45-second video that ends at 35 seconds**

35s instead of a planned 45s is the length drift reported in the QuickDesign skill's voice-continuity reference. It arises when a native first segment from Seedance 2.0 R2V is followed by audio extraction, a voice clone, text-to-speech for segments 2 and 3, two silent Seedance R2V clips, two lipsync passes and a concat. The reference calls this the wrong pipeline and traces the missing seconds to one lipsync setting, which cuts each silent video down to its text-to-speech audio length: `sync_mode=cut_off`.